`build-connector` is what the `month-end-prep` skill in Anthropic's small-business plugin tells Claude to offer when an owner wants the month-end flow to use a tool that isn't connected or listed. It checks the connector directory first and connects through Zapier otherwise, never hand-building against a raw API. The skill calls its named connectors "the tested paths, not a wall." After the connection exists, the new tool joins the skill like any other optional connector and is subject to the same approval gates.